Halfway through a spoken chat about dinner ideas, a caterer named Ines moves on to pricing a 200-guest wedding and wants a different Claude model for it. Her habit has been to end the spoken session, change the model in a typed chat, and start talking again.

The detour is unnecessary. In voice mode, Claude's beta feature for spoken conversations on all plans, she can switch models during the conversation by tapping or clicking the model selector.

The choice works a little more simply than she might expect: she chooses a model, such as Sonnet, Opus, or Haiku, without picking a specific generation. The models available to Ines follow her plan, and Claude Fable is not currently available in voice mode. The feature runs on Claude Mobile (iOS and Android), Claude Desktop, and the web.